**`claude-sonnet-5`, `claude-haiku-5-5` and `claude-opus-4-6`: 15 advisors, plus one**

`claude-sonnet-5` and `claude-haiku-5-5`, as executors (request `model`) in the Claude API's advisor tool (beta), accept 15 advisors: the six Mythos and Fable models (5.2, 5.1 and 5), `claude-opus-5-6`, `claude-opus-5-5`, `claude-opus-5`, `claude-opus-4-8`, `claude-opus-4-7`, `claude-sonnet-5-6`, `claude-sonnet-5-5`, `claude-sonnet-5` and `claude-haiku-5-5`. A `claude-opus-4-6` executor takes those same 15 and adds itself, for 16. Other pairings return `400 invalid_request_error`, as does a `claude-opus-5-6` advisor when the organization doesn't meet its data retention requirement.